On turn two of a Claude Fable 5.2 conversation, a difference in a certain tool's definition has no effect on earlier `thinking` blocks. On turn nine, after a tool-search result has named that tool, the same kind of difference counts. This is how the Claude API's preserved-thinking check treats a tool declared with `defer_loading`: ignored while unnamed, compared afterwards. A tool result or a `tool_addition` that names the tool ends the exemption just as a tool-search result does.